Five calendar days and 0.01 in the business currency are the tolerances for calling two Xero documents a possible duplicate. The dates must be no further apart than that, the `total` amounts must agree that closely, `contact.name` must be identical, and the pair must be either both `AUTHORISED` (unpaid) or one unpaid with the other paid inside the window. Missing any condition means no flag. Weekly recurring bills from one supplier are what most often trip this rule wrongly. It belongs to the month-end-prep skill in Anthropic's Small Business plugin.